**Annotated listing: a nightly Java job whose Claude API call nests under its own span**

This batch program runs once, uses the Anthropic Java SDK, and exits. OpenTelemetry spans, each a record of one operation, show the job's step with the Claude work inside it. `tracer` is the job's OpenTelemetry tracer.

```java
// (a)
var tracerProvider = SdkTracerProvider.builder()
    .addSpanProcessor(SimpleSpanProcessor.create(LoggingSpanExporter.create()))
    .build();
// (b)
OpenTelemetrySdk.builder()
    .setTracerProvider(tracerProvider)
    .setPropagators(ContextPropagators.create(W3CTraceContextPropagator.getInstance()))
    .buildAndRegisterGlobal();
// (c)
var client = AnthropicOkHttpClient.fromEnv();
// (d)
Span span = tracer.spanBuilder("summarize_issues").startSpan();
try (Scope scope = span.makeCurrent()) {
    // call the SDK through client
} finally {
    span.end();
}
// (e)
tracerProvider.close();
```

**(a)** `LoggingSpanExporter`, wrapped in a `SimpleSpanProcessor`, makes this provider print each span to the console.

**(b)** The provider and the W3C trace context propagator are registered as the global OpenTelemetry instance.

**(c)** The Anthropic client is created after that registration.

**(d)** `makeCurrent()` marks `summarize_issues` as the active span for the `try` block, and `finally` ends it whether or not the call throws. Because the SDK is called inside this block, the API span is contained by the SDK span, and the SDK span is contained by the job's span.

**(e)** The provider is closed once the calls are finished.